A code reviewer opens a change written by an agent and finds a single piece so long that she loses track halfway through. She could approve it on trust or send it back. The Datadog team's best practices, published in Anthropic's July 21, 2026 article on Datadog's Temper system, supply a test: can a human hold each artifact in their head to comprehend it?

The team's answer is blunt: "If not, you're back where you started. Keep every generated piece small enough to reason about." The same idea lies behind Temper, Datadog's kernel for verifying and running agent-written specifications, where each artifact is meant to fit in a person's head. By this test the reviewer's change fails, so she asks for it to be split into pieces she can reason about one at a time.